A team building a code-review bot has two similar-sounding options in front of it and can't tell which one keeps stored data in the team's own storage. The options are Enterprise Data Controls and Enterprise Frontier Safeguards (EFS, in beta), and the main difference is where Sealed Safety Data is stored.

With EFS, Sealed Safety Data is written to storage that the customer owns, which is why EFS is Zero Data Retention (ZDR). Under Enterprise Data Controls, the workspace stays on Anthropic-managed storage. That option still offers additional control on Claude Platform: the team can use a customer-managed key, and it can turn off Anthropic Human Review.

If the code-review team wants the data in its own storage, it picks EFS, provided the organization is eligible. If it accepts Anthropic-managed storage, Enterprise Data Controls fits.